**Connecting GitHub so Claude Code can clone a repository in the cloud**

To link a GitHub account to your Claude account, you can reuse your GitHub CLI login through Claude Code's `/web-setup` command, or you can visit https://claude.ai/connect-github and connect there. Either route should be followed by about a minute's wait before you repeat the command that starts the cloud session. These steps are the fix when Claude Code refuses a launch with "GitHub isn't connected to your Claude account", whether no account was ever linked or the connection expired.